The description field, part of the frontmatter in a skill's SKILL.md, is what Anthropic's "The Complete Guide to Building Skills for Claude" says to revise when a skill never loads automatically. The guide offers a quick checklist of three questions. Is the text too generic? A line like "Helps with projects" won't work. Does it include trigger phrases that users would actually say? Does it mention relevant file types, if any apply?